**Hi! Our Zoom calls are all in one language and I'd like the RTMS transcript to stay in it instead of hopping around. Which settings control that?**

Two transcript settings do. `src_language` sets a fixed requested language, and `enable_lid` toggles Language Identification, which is enabled by default. The tip in the RTMS media-types reference of the Zoom plugin for Claude (anthropics/knowledge-work-plugins) is to use `src_language` plus `enable_lid: false` to force a fixed language. For English, whose ID is 9, the transcript part of the media parameters looks like this:

```javascript
transcript: {
  content_type: 5,  // TEXT
  src_language: 9,  // English
  enable_lid: false
}
```

Leave `enable_lid` enabled when you do want automatic language switching. Zoom RTMS transcription supports 36 languages.